**Manifest keys in `SKILL.md` frontmatter**

Frontmatter in a top-level `SKILL.md` can feed the plugin manifest when a plugin is uploaded through the Claude Enterprise Plugins API. The trigger is a declaration of plugin components under a manifest key, for example `commands` or `mcpServers`. The server then merges those keys into the manifest and brings along `description`, `version`, and `license` from the same frontmatter. `hooks` are the exception and remain with the skill. Any value set in both places is taken from `.claude-plugin/plugin.json`.